**I tried `"branch": "main"` on my repo entry in a Claude Managed Agents session, going from memory. What does the Python dict really look like?**

The branch belongs inside a `checkout` object with its own `type` and `name`. A `github_repository` resource, which clones the repository into the session container before the agent starts, is written like this:

```python
import os

repo = {
    "type": "github_repository",
    "url": "https://github.com/owner/repo",
    "authorization_token": os.environ["GITHUB_TOKEN"],
    "checkout": {"type": "branch", "name": "main"},
}
```

This version reads the GitHub Personal Access Token from the `GITHUB_TOKEN` environment variable and checks out `main`. Put the dict in the `resources` list of `client.beta.sessions.create`. The `type`, `url` and `authorization_token` fields are required. `checkout` is optional and defaults to the repository's default branch.